**Where Claude Code reads `allowClaudeInChromeWithManagedMcp`**

`allowClaudeInChromeWithManagedMcp`, the setting that lets Claude in Chrome run next to the MCP servers in `managed-mcp.json`, is read only from settings on the device. The accepted locations are an MDM-deployed plist, an HKLM registry key, or a system `managed-settings.json` file, and it has to be in whichever of those Claude Code selects on that device. This holds even when server-managed settings deliver the rest of the organization's policy. The setting needs Claude Code v2.1.282 or later.